**Q: What does the finished plan look like when I run `/capacity-plan` from Anthropic's Operations plugin?**

The skill, found in Anthropic's knowledge-work-plugins repository, defines a Markdown output template. It opens with a header naming the team or project, the period and the team size:

```markdown
## Capacity Plan: [Team/Project]
**Period:** [Date range] | **Team Size:** [X]
```

Six sections follow that header, in this order:

1. Current Utilization
2. Capacity Summary
3. Upcoming Demand
4. Bottlenecks
5. Recommendations
6. Scenarios

The order runs from how the team is loaded today, through the work that is coming and where it pinches, to suggested actions and a comparison of their outcomes.